One date in the practice profile of Anthropic's privacy-legal plugin is updated automatically: "Last policy sweep", marking the most recent policy-monitor crawl. Beside it the profile notes where the published privacy policy is located and when it was last updated, how output files are named, and which folder holds finished privacy impact assessments, data processing agreement reviews and triage results. In the plugin's template, kept in the claude-for-legal repository, these fields are grouped under the heading "Outputs".